`UpdateAgent`, `UpdateUserProfile`, `UpdateWorkspace` and `UpdateKey` are IAM actions on Claude Platform on AWS that each authorize a `POST` to a resource's ID route:

- `UpdateAgent`: `POST /v1/agents/{id}` (a Claude Managed Agents agent)
- `UpdateUserProfile`: `POST /v1/user_profiles/{id}`
- `UpdateWorkspace`: `POST /v1/organizations/workspaces/{id}`
- `UpdateKey`: `POST /v1/organizations/external_keys/{id}`

The HTTP method matches the one used for creation, yet the action that creates a resource does not authorize these calls.